The session-naming reply supplies the label for a session's row in agent view, the research-preview Claude Code screen for background sessions. In v2.1.211, Claude Code began discarding a naming reply that answers or refuses the prompt instead of labeling it, as can happen with a prompt that is mostly a link. The row then kept a name taken from the prompt text.